Structured outputs, prompt caching and quota management were among the areas where, according to Anthropic's case study, Claude stood out for its integration with Amazon Bedrock. That integration came on top of three tests of performance: accurate answers drawn from a customer's transaction data, calls to the company's systems to draft an invoice or prepare a transfer, and replies quick enough for a conversation inside the app. The company applying those tests was Qonto, which ran its agents' complex missions on Claude Opus 4.5 and Sonnet.